**Credential and header messages in Claude Code**

Each of these Claude Code messages is an authentication error:

- `Could not resolve authentication method`
- `Invalid API key`
- `Your apiKeyHelper script is failing`
- `Invalid auth token · Fix external auth token`
- `Invalid ANTHROPIC_CUSTOM_HEADERS · Fix the environment variable`
- `Invalid request header from the environment · Fix the environment variable`

The group covers both credentials and request headers. The classification is the same in the Claude Code CLI, the Desktop app and cloud sessions, which all wrap one CLI.